Oscar, a site reliability engineer at a furniture retailer, points his uptime monitor at the root address of a new endpoint. Every probe comes back as a failure, though the service is running.

The endpoint is the Claude Tag gateway sample (anthropics/claude-tag-wif-gateway-sample), and its root route, `GET /` or `POST /`, is a readiness route for callers that hold a token. It is not an unauthenticated health check: a probe without a token gets 401, which is what Oscar's monitor receives. The route validates the token and maps it to a principal like every other route. It ignores the request body and forwards nothing to downstream services. It also reveals nothing that a caller cannot already learn from `GET /list-services`, the sample's discovery route. The Claude Tag console's connection check is answered by this same route.